**Thinking on Claude 4-series models**

Thinking, the Claude Platform feature that lets Claude reason before it answers, is supported on six Claude 4-series models. Four belong to the Opus line: `claude-opus-4-8`, `claude-opus-4-7`, `claude-opus-4-6` and `claude-opus-4-5-20251101`. The Sonnet line has `claude-sonnet-4-6`, and the Haiku line has `claude-haiku-4-5-20251001`. Two of the six IDs end in a date, which is part of the ID as listed.